**Losing an agent's report by deleting too early**

Picture an agent on a self-hosted Claude Managed Agents server that writes a report as an output, after which its session turns idle. Removing the session at that moment destroys the report along with it, and the server may not have finished storing it anyway. The signal to watch for is `session.files_synced`, a preview file event. When the wait for it expires with no event, treat the copy as possibly unfinished and check for each expected file before deleting.